How the Model Context Protocol (MCP) project is run is written down in Final Specification Enhancement Proposals (SEPs). Governance overall is SEP-932 (created 2025-07-08), its succession and amendment procedures are SEP-2085 (2025-12-05), and communication practices are SEP-994 (2025-07-17). Working groups and interest groups are formalized in the Standards Track SEP-1302 (2025-08-05), while group governance and the charter template are SEP-2149 (2025-01-15). The contributor ladder is SEP-2148 (2026-01-15). For the proposal process, the PR-based workflow is SEP-1850 (2025-11-20), and the rule requiring conformance tests before a Standards Track SEP becomes Final is SEP-2484 (2026-03-27).